**Asking for deeper reasoning on a single Claude Code turn**

One tricky question in the middle of a session may deserve extra thought without a change to the effort level (the reasoning setting) for everything after it. Writing "think hard" or "think more" triggers nothing special in Claude Code, and neither does plain "think": those words reach the model as normal text. The word that Claude Code actually detects is `ultrathink`. Put it at any position in the prompt, and an in-context instruction asking for deeper reasoning is added for that turn alone.